A construction firm's progress dashboard pulls a JPEG from a site camera's address and wants Claude Opus 5.6 to describe it. The Python job should send the picture's contents inside the request, but the download yields raw bytes.

An `image` block with a `base64` source fits, since its `data` field holds the encoded image. Three imports cover the job: `httpx2` fetches the file, `base64` encodes it, and `anthropic` sends the Messages API request. The `.decode("utf-8")` call turns the encoded bytes into a string.

```python
import anthropic
import base64
import httpx2

image_url = "https://platform.claude.com/docs/images/vision-example.jpg"
image_data = base64.standard_b64encode(httpx2.get(image_url).content).decode("utf-8")

message = anthropic.Anthropic().messages.create(
    model="claude-opus-5-6",
    max_tokens=1024,
    messages=[{
        "role": "user",
        "content": [
            {"type": "image", "source": {
                "type": "base64", "media_type": "image/jpeg", "data": image_data,
            }},
            {"type": "text", "text": "What is in the above image?"},
        ],
    }],
)
```

The dashboard sets `image_url` to the camera's address.